A growth consultant advises Chloe to boost her weather-data Model Context Protocol (MCP) server by listing it five times under different names, with one name suggesting backing from a well-known company.

Both tactics break the Terms of Service of the official MCP Registry, the centralized repository of community MCP servers that is currently in preview. Developers agree not to submit data with the intent of confusing or misleading others. The named examples include spam, off-topic marketing content, servers posted in a way that falsely implies affiliation with or endorsement by a third party, and the same or similar servers posted repeatedly under different names.

Chloe should drop the duplicate names and the implied endorsement. The terms also prohibit promoting or facilitating unlawful online gambling or disruptive commercial messages or advertisements.